Pointing Claude API spans at a collector on another hostname brings two follow-up edits: retype the header values, and either update an existing **Traces endpoint URL** to match the new host of the **OTLP endpoint URL** or empty it. Ending export altogether takes about a minute to apply, whether through **Disable** or through **Delete** under **More actions**. These changes, along with **Save** and **Enable**, are made on the OpenTelemetry destination's own page in the Claude Console.